**Top-level `usage` in a server-side fallback turn**

`usage.input_tokens` is counted once for the turn, and `usage.output_tokens` reflects the answer, when the Claude Messages API serves a turn through server-side fallback. That beta feature, on the Claude API and Claude Platform on AWS, retries classifier-blocked Claude Fable 5 requests on Claude Opus 4.8. In one example response, the Fable 5 attempt shows 408 input and 0 output tokens, the Opus 4.8 attempt shows 412 and 264, and the top level reports:

```json
"input_tokens": 412, "output_tokens": 264
```

Exact per-model attribution comes from `usage.iterations`, which records each attempt separately.